A plant nursery's Java app sends Claude a leaf photo plus a question as a multi-part message. It also counts tokens beforehand and queues bulk jobs. After the move to v3 of the Claude Java SDK (API version `2026-10-21`), every call that passes a list of parts is unresolved.

The builder methods that take a list of content blocks have new names:

| v2 | v2 beta | v3 |
| --- | --- | --- |
| `addUserMessageOfBlockParams` | `addUserMessageOfBetaContentBlockParams` | `addUserMessageOfContentBlockParams` |
| `addAssistantMessageOfBlockParams` | `addAssistantMessageOfBetaContentBlockParams` | `addAssistantMessageOfContentBlockParams` |
| `addSystemMessageOfBlockParams` | `addSystemMessageOfBetaContentBlockParams` | `addSystemMessageOfBlocks` |

The renames cover the builders of `MessageCreateParams`, `StructuredMessageCreateParams`, `MessageCountTokensParams`, and `BatchCreateParams.Request.Params`, so the app's live, token-counting, and batch code all change. The system method breaks the naming pattern, and its blocks differ too: outside beta they are `TextBlockParam`, not `ContentBlockParam`. Versions of `addUserMessage`, `addAssistantMessage`, and `addSystemMessage` that take a `String` are unchanged.